# Anthropic's financial services plugins for Claude: one core, several add-ons

Anthropic publishes a set of open-source plugins that give Claude specialized capabilities for finance work. They cover financial modeling, equity research, investment banking, private equity, and fund administration. The plugins live in a public GitHub repository, and you bring them into Claude by adding that repository as a plugin marketplace, a collection from which individual plugins can then be added.

The repository is organized around a core plugin and add-ons that build on it. The core is the financial analysis plugin. It builds comparable company analyses, discounted cash flow (DCF) models, leveraged buyout (LBO) models, and 3-statement financials. It also carries the shared tools and all of the shared MCP (Model Context Protocol) connectors to financial data providers that the other plugins use, which is why it goes in first.

Two add-ons show how the layers divide the work. The investment banking plugin handles deal documents and deal analysis: it drafts confidential information memorandums (CIMs), teasers, and process letters, builds buyer lists, runs merger models, and creates strip profiles. The equity research plugin serves analysts who cover public companies, writing earnings updates and initiating coverage reports, tracking catalysts, and screening for new ideas. Further add-ons cover private equity, fund administration, and operations.

Not every plugin in the repository was built by Anthropic. LSEG and S&P Global contributed partner-built plugins, and these bring the two companies' financial data and analytics directly into Claude.